Students in a coding bootcamp get an agent that works on their practice projects. The instructor wants learners to see and confirm every step the agent takes, so the developer added "ask before doing anything" to the prompt. A platform setting enforces this directly.

Claude Managed Agents (beta) can apply one permission policy to every tool in the agent toolset, `agent_toolset_20260401`. The `always_ask` policy makes each call wait for approval. In Python, pass it through `default_config` together with `name` and `model`:

```python
agent = client.beta.agents.create(
    name="Bootcamp Pair Programmer",
    model="claude-opus-5-6",
    tools=[{
        "type": "agent_toolset_20260401",
        "default_config": {"permission_policy": {"type": "always_ask"}},
    }],
)
```

Omitting `default_config` in the API leaves the default, `always_allow`, where calls run unchecked. On Amazon Bedrock the default is `auto`, or `always_ask` where `auto` isn't available.